At a retail chain on a usage-based Claude Enterprise plan, leadership has decided to change whether employees see the detailed breakdown of their own Claude activity. The Primary Owner is on leave, and the finance systems manager wonders who else can make the change.

The control is the Member analytics toggle, which determines whether members see the hourly view and usage breakdowns in Settings > Usage across the whole organization. Owners, Primary Owners, and custom roles with the Billing permission set to "Can manage" can all use it. If the finance manager holds a custom role with that Billing permission, she can act herself; otherwise any Owner can. The steps are short: find the Member analytics toggle, then switch it on or off.